Of three one-turn system messages in an eight-message agent loop request, the model receives two. The one at `messages[3]` is no longer delivered, because the tool results at `messages[5]` are a later user message. It keeps its slot, which leaves everything ahead of the thinking block in the assistant turn at `messages[4]` as it was. The ones at `messages[6]` and `messages[7]` have no user message after them, so both are delivered in that order. All three set `clear_at: "next_user_message"`, which makes them turn-scoped system messages, a Claude Messages API beta that needs the header `mid-conversation-system-clear-at-2026-08-21`.